A startup founder has been customizing a sample agent app and added one more setting to the code that starts each conversation. Now choosing a model fails with a bad-request error.

He is editing the road trip planner quickstart (anthropics/claude-quickstarts), where the model picker uses `agent_with_overrides`, the Claude Managed Agents selector that overrides fields of an agent when a session is created. Only five fields may be overridden: `model`, `system`, `tools`, `mcp_servers` and `skills`. A selector carrying any other key gets a 400 with `agent_field_not_overridable`. That error also shows that his org's gate for the selector is open.

In this quickstart the error happens only if someone edited the `sessions.create` call in `src/app/api/session/route.ts`. He opens that file and removes the extra key.